**I'm tidying the namespace after a Claude Enterprise MCP tunnel install. Which Kubernetes Secrets must survive?**

Always keep `tunnel-connect`. The others depend on how your certificates were set up. Keep `tunnel-ca` (your own certificate authority, or CA) or `tunnel-tls` (your own server certificate) for as long as `values.yaml` names it.

If you chose the **Setup token** or **Your own CA** option, also keep the Secret called `mcp-tunnel`. It holds the CA key that renews the proxy's server certificate.

The one meant for removal is `tunnel-setup`, which stores the setup token. A running install doesn't need that token, so you delete its Secret once setup passes and have an Owner revoke the token.